**Worked Example: One `/research` Request From Topic to Report**

The research-agent demo in Anthropic's claude-agent-sdk-demos repository coordinates subagents, which are specialized agents that each take one part of a job. This example follows the instructions that its `/research` slash command gives Claude. Suppose a user enters:

```
/research quantum computing developments in 2025
```

The command's prompt opens with the line "Research the following topic thoroughly: $ARGUMENTS". The `$ARGUMENTS` placeholder stands for the topic typed with the command, here "quantum computing developments in 2025".

**Dividing the topic.** Claude's first instruction is to pick 2-4 key subtopics or angles that cover the subject comprehensively without redundancy. Assume that it settles on three.

**Searching in parallel.** Next, the command has Claude spawn researcher subagents for each subtopic. Every researcher should run 3-7 web searches and concentrate on authoritative, recent sources, which the command dates as 2024-2025. With one researcher on each of the three subtopics, that range works out to between 9 and 21 searches in total.

**Saving what was found.** Findings belong in `files/research_notes/`. The filenames should be clear and descriptive, and the notes should carry source URLs so that the material can be cited.

**Writing it up.** Only after all of the research is complete does the last step begin. Claude is told to spawn the report-writer subagent automatically at that point, and the result is to be a comprehensive synthesis placed in `files/reports/`.